Counting back 2.5 calendar months from a Model Context Protocol release date gives a planning target for soft freeze, and not the binding deadline. The same holds for every MCP milestone stated as whole or half months before release. A contributor who needs an exact date or deadline finds it in the published release calendar, the authority that SEP-3398 (accepted 2026-10-14) names for precise timing.